**Q: I believed Anthropic saw one undifferentiated stream of calls from our self-hosted Claude Managed Agents server. Not true?**

Not when the Claude API is your inference provider. Each model call then carries up to three headers holding IDs that your server generated:

- `anthropic-managed-agents-session-id` holds the ID of the session that the call serves.
- `anthropic-managed-agents-agent-id` holds the ID of that session's agent.
- `anthropic-managed-agents-environment-id` holds the ID of that session's environment.

These let Anthropic attribute usage to a particular session, agent, or environment. There is no setting that switches them off. The IDs contain no names and no content, though each encodes the time at which your server created it. Under any provider other than the Claude API, the server never sends these headers.